**`setup.skip: false` plus a full sync**

`setup.skip: false` is the first move when an Argo CD install of a Claude Enterprise MCP tunnel needs setup to run again.

```yaml
setup.skip: false
```

A full sync follows. When the previous sync failed, start the new one the way the fix "An Argo CD sync fails at setup" describes. A last step applies to installs with their own certificate authority (CA): change `setup.skip` back to `true`.